**Q: I thought PR Steward watched a pull request until it closed. Mine sat open during a holiday and PR Steward dropped it. Is there a timeout?**

There is an inactivity cutoff. Claude Code's PR Steward stops watching a GitHub pull request when no person has commented or reviewed, and nobody but PR Steward has pushed, for a number of days. The comment gives the number in place of `<N>`:

```text
Claude PR Steward stopped watching this pull request because for <N> days no person has commented or reviewed here
```

PR Steward's own pushes don't count as activity. To bring it back, add the `claude-pr-steward-watching` label or comment `@claude steward`.